**Questions and answers about the Diffit plugin listing**

*Where does Diffit appear on claude.com?*
It appears in the Claude marketplace, in the section for plugins. The page has an "Add to Claude" link that opens in a new tab.

*How does the listing sum Diffit up?*
Its tagline is a single phrase: "Quality, classroom-ready resources for anything."

*How broad is "anything"?*
The longer description on the page says that Diffit's supplemental resources and differentiation support are available for "any topic, skill or standard." That breadth is the listing's claim about the product.

*Who does what when a resource is made?*
In the workflow that the listing describes, the user tells Claude what is needed. Diffit then generates it, and the user watches as that happens.

*Where are changes made afterward?*
The listing places that work in Diffit. A user opens the generated resource in Diffit, where it can be edited and activities can be added to it.

*What can a user do with the finished resource?*
Two options are named on the marketplace page. The resource can be printed from Diffit, or it can be exported to the user's favorite tool. The listing does not name particular export destinations.